**Unset `ANTHROPIC_API_KEY` before a flagged message read**

`ANTHROPIC_API_KEY`, like `ANTHROPIC_AUTH_TOKEN`, overrides the access token that the CLI and the SDK would otherwise use. That matters on Claude Platform when you read a Safety Case's flagged messages through the beta Safety Cases API, because those tools take the `flagged_messages:read` token from your CLI sign-in or your Workload Identity Federation settings. Clear both variables, along with any other variable that overrides the token:

```bash
unset ANTHROPIC_API_KEY ANTHROPIC_AUTH_TOKEN
```